Ten attempts to resend a failed request give an agent room to ride out a short API overload while a slow tool is still working. With the SDK's default of 2 retries, the same overload could end the loop with an async call (one answered as `"running"`) unfinished. For that reason, the client in Anthropic's example Python async tool loop for the Claude Messages API is allowed up to 10 retries.